Halfway through a release day, a QA engineer named Olga hit an error in Claude Code while Claude was reading an artifact through her company's proxy:

```text
the proxy refused the connection to the artifact's content host (HTTP 502)
```

She knew that 407 points to missing proxy credentials and that 403 means the proxy won't tunnel to `*.frame.claudeusercontent.com`, but 502 was neither. In Claude Code's "proxy refused the connection" error, any status besides those two means that the proxy had its own reason for leaving the tunnel unopened. Being unable to reach the host is one such reason. The 502 came from the proxy in reply to Claude Code's `CONNECT` request, and the artifact host never responded. Olga's next step is to look that status up in the proxy's logs.